# Troubleshooting: authentication errors in Claude Code GitHub Actions with a cloud provider

**Applies to:** workflows that run `anthropics/claude-code-action` through Amazon Bedrock, Google Cloud's Agent Platform or Microsoft Foundry.

**Symptom:** the run fails with an authentication error.

**Background:** a failing cloud-provider run usually falls into one of two groups, authentication errors or trigger and CI problems. This entry covers the first group. These workflows keep no long-lived cloud credential in the repository. GitHub issues an OpenID Connect (OIDC) token, and your cloud, configured to trust that token, exchanges it for credentials.

**Likely cause:** an OIDC misconfiguration. It is the usual reason for an authentication error on all three providers.

**Check 1: the token permission.** GitHub requires `id-token: write` before it issues the OIDC token. Confirm that the workflow's permissions include it:

```yaml
permissions:
  contents: write
  pull-requests: write
  issues: write
  id-token: write
```

**Check 2: the repository condition.** The trust configuration is the cloud-side setup that accepts the workflow's token. Open it and compare its repository condition with your repository. The two must match exactly.

**Check 3: the secret names.** Every `secrets.` reference in the workflow file has to use the same name as a secret you added to the repository. The standard names are:

| Provider | Secrets |
| - | - |
| Amazon Bedrock | `AWS_ROLE_TO_ASSUME` |
| Google Cloud's Agent Platform | `GCP_WORKLOAD_IDENTITY_PROVIDER`, `GCP_SERVICE_ACCOUNT` |
| Microsoft Foundry | `AZURE_CLIENT_ID`, `AZURE_TENANT_ID`, `AZURE_SUBSCRIPTION_ID` |

A workflow that uses a custom GitHub App also reads `APP_ID` and `APP_PRIVATE_KEY`, so compare those names too.